Roughly 98% AI-authored code is the figure Anthropic's customer Q&A gives for a software company working in highly regulated healthcare, a field where new tools usually sit for weeks before they get going. The company is League, a medium-sized North American business whose customers are health plans and providers and which has been building software for them for close to 12 years.